An internal dashboard for a moving-company quote bot needs to list what sits in the team's S3 bucket, and its author must know which paths hold which files and whether they stay forever.

For customer-owned storage under Enterprise Frontier Safeguards (EFS, in beta) on Claude Platform, each kind of file has a prefix:

| Prefix | Contents | Written by |
| --- | --- | --- |
| `transcripts/` | Transcripts | Anthropic |
| `review-cases/`, `review-summaries/`, `review-notices/` | Safety Case files | Anthropic |
| `review-responses/` | Your team's responses | Your team |

None of these files is permanent. The setup file, which you get from the Claude Console, includes lifecycle rules that expire all of them, your team's responses included, after the number of days set for each. The dashboard should expect older entries to disappear.